A social media manager submits a one-line post for review and dreads getting back a paragraph about what to change instead of a usable line. Her colleague, reviewing a long product page, has the opposite fear: the whole page pasted back at him.

The marketing-claims-review skill in Anthropic's claude-for-legal product-legal plugin scales its "Suggested revision" block to the length of the asset. For short assets, meaning under 50 words, or a tweet, headline, one-liner, tagline or short ad, the block is the actual revised copy, ready to copy and paste; a meta-description of changes is never acceptable there. Assets over 50 but under 300 words get revised copy with the fixes applied inline. At 300 words or more, the changes arrive as a bulleted diff, such as "Strip Claim 1. Rewrite Claim 3 to drop 'any.'"